A junior equity research associate has been asked to map out who a mid-sized retailer is up against before a team meeting, and she wonders whether her firm's Claude setup has a shortcut for it. It does if the financial-analysis vertical plugin is installed. That plugin belongs to Claude for Financial Services, Anthropic's GitHub repository anthropics/financial-services, where vertical plugins bundle skills, slash commands and data connectors by financial-services area.

The plugin includes a `competitive-analysis` slash command, described as "Create a competitive landscape analysis". Its argument hint is `[company or industry]`, so she supplies either the retailer's name or the industry it operates in. The command's header reads:

```yaml
---
description: Create a competitive landscape analysis
argument-hint: "[company or industry]"
---
```

The repository states that its outputs are drafts for review by a qualified professional and are not investment advice.